The sandbox network permission dialog in Claude Code asks whether to allow a connection to a host. Version 2.1.191 improved it so that a host allowed with "Yes" is remembered for the rest of the session. Before that version, the dialog prompted again on every connection, even to a host that the user had already allowed.